**Saving tokens or saving time with Claude Sonnet 5**

A workload where cost matters, and where fewer tokens are worth some loss of intelligence, fits the `medium` value of the effort parameter on Claude Sonnet 5. A different case is a brief, narrowly scoped task, or a job where latency matters and the outcome does not hinge on intelligence. Those are the situations to keep `low` effort for. Both values sit below the default of `high`.